**Why would a reconciliation job for Anthropic organization webhooks need to look at the endpoint itself? I figured checking our keys and buckets was enough.**

The endpoint can be switched off without your knowledge. With organization webhooks (beta, Claude API), Anthropic sends no notice in three situations: when it drops an event, when it disables an endpoint, and when it skips an event because the endpoint is disabled. A job that inspects only keys and buckets could run for a long time without noticing that deliveries had stopped.

On every catch-up run, first confirm that the endpoint's `state` field is `enabled`; `GET /v1/organizations/webhooks/{webhook_endpoint_id}` returns it. Then go through the resources behind each event group you use: user profiles, encryption keys, or customer-owned storage buckets.